**Q: Why not have MCP clients simply drop a mirrored header when it gets too big? That seems safer.**

SEP-2243 (created 2026-02-04, Final), the Model Context Protocol's Streamable HTTP header design, rejected a rule such as "omit headers exceeding 8192 bytes". If a client left out an oversized header, servers and intermediaries that route on it would have to parse the body or reject the request, undermining the purpose of exposing values in headers. Any threshold would be arbitrary: too low for some deployments, irrelevant for others. SDK maintainers would have to build and test limit checks that rarely apply. HTTP already rejects oversized headers with `413 Request Entity Too Large` and `431 Request Header Fields Too Large`, which clients must handle regardless. The current MCP specification reflects any later changes.